**Worked Example: Drawing Boundaries for a Customer Service Agent**

This example applies the "Define agent boundaries" phase of Anthropic's "Zero Trust for AI Agents" guide to a customer service agent.

**Permitted actions.** A first draft says the agent may "help with customer service." The guide counts that wording as vague, with no clear boundary. The team writes down instead that the agent may read customer records, summarize information and draft responses. It then enforces the list granularly through permissions, because telling an agent "Don't do this" is a different thing from prohibiting the action.

**Escalation triggers.** These identify what needs human review before the agent proceeds. The guide offers high-value transactions, access to sensitive data categories and communications with external parties as cases that might require approval, with thresholds balancing security against operational efficiency. A team using Claude Code has native support through the "ask" parameter in settings.json and through hooks.

**Scope limits.** The agent has no need for HR systems, even if its underlying service account technically permits access. The best remedy, in the guide's view, is to limit the accounts given to the agent. Its database access via API is set to read, since these duties need no write access, and reading is confined to the data the job requires. The rule is Least Agency and deny by default, at all times.

**Blast radius.** With those settings in place, the team asks what could go wrong if the agent or system were compromised. It applies the "impossible vs. tedious" test. Suppose the containment plan depends on an attacker having to make many requests or bypass several rate limits. That plan relies on friction and is assumed to fail. If the risk remains unacceptable, the team tightens the earlier settings further.